**Q: I work in a company's legal department and someone mentioned GC AI. What is it built for?**

GC AI is a legal platform powered by Claude and designed around how in-house legal teams actually work. Anthropic's *The Founder's Playbook: Building an AI-Native Startup* includes it among its founder stories and says GC AI's founders used their domain expertise to build it. The playbook calls the platform responsive and names three features of in-house work that it was built for: company-specific playbooks, cross-functional stakeholders, and variable risk tolerance thresholds. Put plainly, those are a company's own playbooks, the people from other functions who have a stake in a matter, and risk thresholds that vary.